A small weather-lookup server that Tomás maintains for the Model Context Protocol (MCP) starts receiving calls with an unfamiliar `modelcontextprotocol.io/task` key in `_meta`. His server answers instantly and tracks no background jobs, so he considers rejecting those calls.

Rejecting them would break the rules of SEP-1686 (Tasks, created 2025-10-20), which records the experimental tasks feature of the `2025-11-25` specification. That key asks the receiver, meaning the side handling the request, to wrap it in a task that can be polled later. A receiver without task support for a request must process it normally and ignore the task metadata. Tomás's server should simply return the weather.

Should he add support later, it need not cover everything: a receiver may choose which request types support tasks. SEP-1686 is a historical record, and the draft specification moves tasks into the `io.modelcontextprotocol/tasks` extension (SEP-2663).